# Four mistaken assumptions about tracing Managed Agents with the Anthropic SDK

OpenTelemetry tracing in the Anthropic SDK (SDK tracing) emits spans from your application. API tracing is its counterpart for what happens in the Claude API. These assumptions about the two are wrong.

**"Any AWS route lists the same APIs."** Amazon Bedrock lists SDK tracing for the Messages API only, and so does Amazon Bedrock (bedrock-runtime). Claude Platform on AWS differs from both: it lists Managed Agents too.

**"Microsoft Foundry supports all models, so it must list every API."** The all-models support on Microsoft Foundry applies to tracing the Messages API. Managed Agents does not appear among the APIs listed for SDK tracing there.

**"Every Managed Agents tool span comes from one place."** The origin of a tool's span depends on what executed the tool. When the API runs it, API tracing covers it. When an SDK's session tool runner runs it, or the environment worker in a self-hosted sandbox does, the span comes from SDK tracing. A self-hosted sandbox is one where your sandbox runs the tools, which is why those tool spans come from the SDK instead of the API. An application in which the API runs some tools and a session tool runner runs others needs both kinds of tracing to see them all.

**"Tool tracing for Managed Agents is the same in every SDK language."** It is specified for three SDKs: Go, Python and TypeScript. Those three trace tool execution at two points. One is each tool run by their session tool runner. The other is each tool run by their environment worker in a self-hosted sandbox, where the worker also emits a span for each request that it sends.